**Q: How does an Azure Functions app get the Entra token that it trades for Claude API access? My VM code that hits the metadata IP doesn't work there.**

The Azure Instance Metadata Service isn't reachable on App Service, Functions or Container Apps. On those platforms, send a GET to the URL in the `IDENTITY_ENDPOINT` environment variable, with the header `X-IDENTITY-HEADER` set to the value of `IDENTITY_HEADER`. In Python:

```python
import os
import requests

response = requests.get(
    os.environ["IDENTITY_ENDPOINT"],
    headers={"X-IDENTITY-HEADER": os.environ["IDENTITY_HEADER"]},
    params={"api-version": "2019-08-01", "resource": "api://<APP_ID>"},
    timeout=5,
)
response.raise_for_status()
token = response.json()["access_token"]
```

`<APP_ID>` is the client ID of the app registration that represents the Claude API audience. The `access_token` field holds the managed identity's Entra token, which Workload Identity Federation exchanges for an Anthropic access token.